**Would a skipped `jti` check be noticed?**

An authorization server could ignore `jti` or `typ` on workload authorization grants and still pass when the operator of a self-hosted Claude Managed Agents deployment runs its tests. Untested checks like these get confirmed by reviewing the configuration. The MCP server is tried separately and must answer `401` both to a valid token meant for another audience and to a working token after two letters near its end are swapped. Only `agent_id` (expecting `invalid_grant`) and `scope` (expecting `invalid_scope`) fall within the operator's tests.